**Backoff loops and the monthly tier cap**

A retry loop that treats every Claude API 429 alike will keep getting errors once the organization has spent up to the monthly cap for its usage tier. Those failures last until access resumes, and the responses include no `retry-after` header. Have your handler check the error code, which distinguishes a rate limit from this case, the tier spend-cap 429 (type `rate_limit_error`).